An operations engineer wrote a deployment skill with a long, careful explanation of when it applies, close to 2,000 characters. He suspects Claude is not seeing the last part.

Claude Code cuts that text. Each turn Claude sees a skill listing showing every skill's `description` and `when_to_use` text, and `skillListingMaxDescChars` caps how many characters appear per skill. The default is `1536`, and anything beyond the cap is cut off. The value is a positive integer and can go in any settings file:

```json
{
  "skillListingMaxDescChars": 2048
}
```

Raising it preserves long descriptions but costs more context per turn. Someone with many skills might lower it instead, so more skills fit under `skillListingBudgetFraction`, the listing's share of the context window.